**Turning a Go function into a tool for Claude**

Making a Go function callable through the Claude Go SDK's beta tool runner (the helper that handles the tool-calling loop) takes a name, a description and the function itself as a handler. Import `github.com/anthropics/anthropic-sdk-go/v2/toolrunner`, pass the three values, and check the error returned beside the tool. The constructor for this job is `toolrunner.NewBetaToolFromJSONSchema`.

```go
type GetWeatherInput struct {
	Location string `json:"location" jsonschema:"required" jsonschema_description:"The city and state, for example, San Francisco, CA"`
}

getWeather, err := toolrunner.NewBetaToolFromJSONSchema(
	"get_weather",
	"Get the current weather in a given location.",
	func(ctx context.Context, input GetWeatherInput) (anthropic.BetaToolResultBlockParamContentUnion, error) {
		return anthropic.BetaToolResultBlockParamContentUnion{
			OfText: &anthropic.BetaTextBlockParam{Text: "20°C, Sunny"},
		}, nil
	},
)
if err != nil {
	log.Fatal(err)
}
```